Giving a whole team of field technicians access takes one installation by the company's admin, according to the Claude marketplace listing for this field service plugin. After that single step, the listing says, every tech has it. The plugin described this way is Techpool, which brings Techpool field service operations, including field work reports, expenses and invoices, into Claude.